**Train and test disagree before any change was made**

Suppose nothing in a Claude-powered app has been edited yet, and its average on the eval cases to be studied (train) differs from its average on the held-out cases (test) by more than noise. That gap calls for re-drawing the split, and the time to do so is before the first improvement round begins. Means that match within noise let the split stand. Comparing the two averages is the check that follows the baseline run in an eval hill-climb.